A CFO with two minutes before a meeting needs to know how much went out, how much came in and what the fee was on one on-chain transaction. The widget from the tres-tx-story skill, part of the TRES Finance plugin for Claude Code, puts those answers around its diagram.

At the top is a single-line header: a shortened hash in a monospace hash pill, then the chain, date, function name and a success mark.

```
[hash-pill: 0xABCD...1234]   Chain · Date · function() · ✓ success
```

Below the diagram sits a three-column grid of stat cards for total sent (red), total received (green) and gas paid (orange). Values look like `−$272,910`, `264K LP` or `0.127 ETH` and are kept under 12 characters. When several assets are involved, a muted 11px sublabel gives the token breakdown.